Five things fall inside an estimator's design confirmation, and only as they were displayed: the part model (by document reference, or the hand-entered feature list), the tolerances as read, the datum assumptions including each inferred datum by name, the operation list, and the answers to questions the model raised. Nothing outside that list is approved. This is the scope of a yes at Chain 1's Gate 3 in the Claude for Manufacturing plugin, per its `approval-gates.md` file.